**How long a 27-page narration runs, and what the call needs**

Well over 20K output tokens, and possibly a few minutes of waiting: that is what narrating a 27-page slide deck with `claude-sonnet-5-5` takes in the Claude Cookbook example. The helper used for the recipe's shorter questions calls `client.messages.create` with `max_tokens=8192` and cannot hold that much output. A request this long must also be streamed under the Anthropic Python SDK's rules. The narration call therefore switches to `client.messages.stream` and sets `max_tokens=32000`.

```python
# Helper call for short answers
client.messages.create(model="claude-sonnet-5-5", max_tokens=8192, messages=messages)

# Call for the full narration
with client.messages.stream(model="claude-sonnet-5-5", max_tokens=32000, messages=messages) as stream:
    narration_response = stream.get_final_message()
```